A wildlife survey tool asks Claude to locate animals in large trail-camera photos, then converts the returned boxes back to the original photo's size. The conversion has the number 1,568 hard-coded. On Claude Haiku 5.5 the boxes sit off the animals, yet every request succeeds and the logs are clean.

The stale limit is the cause. Rescaling point or bounding-box coordinates with limits other than Claude Haiku 5.5's own can make them wrong with no error.

Claude Haiku 4.5 and earlier Haiku models use the standard image tier, which downscales images above 1,568 pixels on the long edge or 1,568 visual tokens. Claude Haiku 5.5 uses the high-resolution tier, which downscales above 2,576 pixels on the long edge or 4,784 visual tokens. The developer updates both the long-edge limit and the visual-token limit in the rescaling code.